Every time an access token ran out, the maker of a code-review bot emailed that customer and asked them to approve the app again. The bot uses Linked billing, part of Claude Platform OAuth (a beta service), where each customer's access token can bill only that customer. A refresh token makes the emails unnecessary. It exists when **Offline access** is on for the app and the customer approved `billing:attribution offline_access`.

The back end POSTs a JSON body with five fields to `https://auth.claude.com/v1/oauth/token`. The `client_assertion` is a JWT that authenticates the app to `auth.claude.com`. This Python reads it from the file that `CLIENT_ASSERTION_FILE` names and strips whitespace:

```python
import os
from pathlib import Path

assertion = Path(os.environ["CLIENT_ASSERTION_FILE"]).read_text().strip()
request = {
    "grant_type": "refresh_token",
    "refresh_token": stored_refresh_token,
    "client_id": "clid_01ABcDeFgHiJkLmNoPqRsTuV",  # your app's ID
    "client_assertion_type": "urn:ietf:params:oauth:client-assertion-type:jwt-bearer",
    "client_assertion": assertion,
}
```

Leave out a `scope` parameter, which gets `invalid_scope`. A refresh replaces the refresh token that you sent.